**No error was raised, yet the Claude API gave no answer**

A support bot logs HTTP 200 for a Claude API Messages call, and the user still sees nothing useful. Error handling never ran, because a refused request is returned as a 200 response. Testing for empty `content` is the wrong check, since a refusal partway through leaves blocks in it. Testing `stop_details.category` or `stop_details.explanation` is also wrong, since both can be `null` on a real refusal. The field that identifies the case is `stop_reason`, whose value is `"refusal"`.